**Why Claude's Office add-ins can't redirect sign-in to localhost**

A loopback redirect needs a local web server to catch it, and Claude's add-ins for Excel, PowerPoint, Word and Outlook have none, since Microsoft 365 hosts them in a sandboxed browser frame. Their storage is also walled off from the browser tab where the user signs in. For flows such as MCP connector authorization or Google sign-in for Vertex AI, the identity provider must therefore send the browser to a registered HTTPS address. That address is a callback page on `pivot.claude.ai`, which shows the authorization code for the user to copy into the add-in.